**Q: After my TypeScript Claude Agent SDK stream finishes, what's the right way to roll files back to a checkpoint I stored earlier?**

Start a second `query()` that resumes the session. While reading the first stream, save `message.session_id` into `sessionId`. Reuse the checkpointing options, add `resume`, and pass an empty prompt, whose job is to open the connection. Call `rewindFiles()` on that new query from inside its loop, then break. `target.id` below is the stored checkpoint UUID, taken from a prompt that started a turn.

```typescript
const opts = {
  enableFileCheckpointing: true,
  permissionMode: "acceptEdits" as const,
  extraArgs: { "replay-user-messages": null }
};

const rewindQuery = query({
  prompt: "", // Empty prompt to open the connection
  options: { ...opts, resume: sessionId }
});

for await (const msg of rewindQuery) {
  await rewindQuery.rewindFiles(target.id);
  break;
}
```